A developer building a lab-notebook app asks Claude to save a number to a file, then makes a second API call asking for its square. The second call can't find the file, because it ran in a new sandbox.

The code execution tool on the Claude API supports container reuse. A container is the sandbox where Claude runs commands, and its ID comes back in the response. Passing that ID as the top-level `container` parameter keeps the files available. In the Python SDK:

```python
client = anthropic.Anthropic()
tools = [{"type": "code_execution_20250825", "name": "code_execution"}]

response1 = client.messages.create(
    model="claude-opus-5-6",
    max_tokens=4096,
    messages=[{"role": "user", "content": "Write a file with a random number and save it to '/tmp/number.txt'"}],
    tools=tools,
)

response2 = client.messages.create(
    container=response1.container.id,
    model="claude-opus-5-6",
    max_tokens=4096,
    messages=[{"role": "user", "content": "Read the number from '/tmp/number.txt' and calculate its square"}],
    tools=tools,
)
```

The second request carries only the new user message, yet the file is readable. Containers expire 30 days after creation.